**Posture calibration in `/ip-legal:cease-desist`**

The `/ip-legal:cease-desist` skill, part of the ip-legal plugin in Anthropic's claude-for-legal repository, calibrates each cease-and-desist letter it drafts in send mode (`--send`) to the user's enforcement posture. It reads the `Default posture:` value under `## Enforcement posture` in the practice profile, the plugin's `CLAUDE.md` configuration file. That value is aggressive, measured or conservative. When the active matter's `matter.md` file contains a matter-level override, the override beats the practice default.